Every afternoon, Diego clicks through the same approval questions while Claude Code works on his mobile app. He wants his own script to answer the routine ones for him.

A `PermissionRequest` hook does this. Hooks are handlers that Claude Code runs at set points, and this event runs when Claude Code is about to ask for permission to use a tool. It matches on tool name, with the same values as `PreToolUse`, such as `Bash`. The hook allows or denies on the user's behalf by returning a `decision` object:

```json
{
  "hookSpecificOutput": {
    "hookEventName": "PermissionRequest",
    "decision": {
      "behavior": "allow"
    }
  }
}
```

Setting `behavior` to `"deny"` refuses the request. Exit code 2 isn't read as a decision on this event, and an allow can't approve what a deny rule refuses unless a mod, a plugin that registers JavaScript function hooks, overrides the rule.